A small tutoring company still sends its essay feedback requests to Claude Opus 4.1. Marcus, who maintains the service, is reviewing dependency updates and wants to know whether any of them say something about that model's status before he plans next quarter's work.

One release bears directly on his question. Version 0.4.0 of the AWS SDK package in Anthropic's TypeScript SDK repository (anthropic-sdk-typescript), released on 2026-06-05, marked Claude Opus 4.1 as deprecated. The change was listed as an API feature of that release.

If Marcus upgrades from 0.3.0 to 0.4.0 or a later version, his TypeScript project picks up that marking. He can cite 0.4.0 and its date when he tells his team that Claude Opus 4.1 carries a deprecated label in the SDK.